"Budgetary estimate" is the title that the quote-build skill in Claude for Manufacturing gives the customer document for a path A line, one priced from text specifications with no drawing. It is not titled a quotation, although it stays inside the `=== CUSTOMER QUOTE — SENDABLE ===` block. Its assumptions carry this wording: "This is a budgetary estimate based on the written specifications you provided, for planning only. It is not an offer; we will send a firm quotation on receipt of a released drawing."